**I expected to list a memory store on Google Cloud (Anthropic managed) with my Anthropic API key and `api.anthropic.com`. A teammate says the URL and token are different. Who's right?**

Your teammate is right. On Google Cloud (Anthropic managed), the beta List Memories call goes to `claude.googleapis.com`, and the URL carries your project, the `global` location and your workspace ID before `/invoke/v1/memory_stores/...`. The bearer token comes from `gcloud auth application-default print-access-token`:

```bash
curl https://claude.googleapis.com/v1/projects/$ANTHROPIC_GOOGLE_CLOUD_PROJECT/locations/global/workspaces/$ANTHROPIC_GOOGLE_CLOUD_WORKSPACE_ID/invoke/v1/memory_stores/$MEMORY_STORE_ID/memories \
    -H 'anthropic-version: 2026-10-21' \
    -H 'anthropic-beta: agent-memory-2026-07-22' \
    -H "Authorization: Bearer $(gcloud auth application-default print-access-token)"
```

The other two headers, `anthropic-version: 2026-10-21` and `anthropic-beta: agent-memory-2026-07-22`, are the same ones used in the direct Claude API request. Set `MEMORY_STORE_ID` to the `memstore_...` ID of the store you want to list.